**`old_str` must match exactly**

`old_str` is the parameter of the `str_replace` command that holds the text to be replaced. The command belongs to the text editor tool, `str_replace_based_edit_tool`, in the Claude Messages API. The value must match the file's text exactly, and whitespace and indentation count as part of the match. In the `input` below, the four leading spaces in `old_str` have to be present in `primes.py` just as written.

```json
{
  "command": "str_replace",
  "path": "primes.py",
  "old_str": "    for num in range(2, limit + 1)",
  "new_str": "    for num in range(2, limit + 1):"
}
```